A budget analyst at a regional newspaper is building a spreadsheet of granted raises to Claude spending caps. A cap that covers a day means something very different from one that covers a month, so he wants a column for the time span and needs to know which spans exist.

The Claude API supplies this in the `period` field of the `IncreaseRequestApproveResponse` object, the response type for approving a spend limit increase request. The field's type is `SpendLimitPeriod`, and it takes one of three values:

- `"daily"`
- `"weekly"`
- `"monthly"`

A spend limit is a cap on metered spend for one scope and period, which is why the period matters when comparing rows. The analyst can restrict his column to those three lowercase strings and group the raises by them.